Docker Compose 2.24, cosign 3 and OpenSSL 3 are the version numbers to check before installing a Claude Enterprise MCP tunnel with Docker Compose. For Docker Compose and cosign, later versions also qualify. The machine has to run Linux, and a VM is acceptable. Whoever performs the installation needs a user account that can use `sudo` and reach Docker.